**Example custom output style for Claude Code: "Diagrams first"**

"Diagrams first" is an example of a custom output style, a Markdown file that changes how Claude responds in Claude Code. Its frontmatter sets `name`, `description`, and `keep-coding-instructions: true`, which preserves Claude's coding behavior. The body under the closing `---` holds the instructions, which here make each explanation open with a Mermaid diagram.

```markdown
---
name: Diagrams first
description: Lead every explanation with a diagram
keep-coding-instructions: true
---

When explaining code, architecture, or data flow, start with a Mermaid diagram showing the structure, then explain in prose.

## Diagram conventions

Use `flowchart TD` for control flow and `sequenceDiagram` for request paths. Keep diagrams under 15 nodes.
```